# A pairing session: "Where is the region in this C# code?"

Two engineers read a C# service that calls Claude Opus 4.6 through the Anthropic C# SDK on Amazon Bedrock's `bedrock-runtime` endpoint.

```csharp
using Anthropic.Bedrock;
using Anthropic.Models.Messages;

AnthropicBedrockClient client = new(
    await AnthropicBedrockCredentialsHelper.FromEnv()
    ?? throw new InvalidOperationException("AWS credentials not configured.")
);

var response = await client.Messages.Create(new MessageCreateParams
{
    Model = "us.anthropic.claude-opus-4-6-v1",
    MaxTokens = 256,
    Messages = [new() { Role = Role.User, Content = "Hello, world" }],
});
```

**Priya:** I can find two namespaces, a guard for missing credentials and a request with three properties. No region appears anywhere.

**Tomas:** A client built from `AnthropicBedrockCredentialsHelper.FromEnv()` gets it from the `AWS_REGION` environment variable. Ruby's `Anthropic::BedrockClient.new` does the same when it's called with no arguments.

**Priya:** Can the variable hold any region?

**Tomas:** Not with this model ID. `us.` is a regional prefix, also called CRIS, and the receiving region must be one it covers. `us-west-2` works for `us.`. An `au.` ID, on a model that takes that prefix, would go somewhere like `ap-southeast-2`.

**Priya:** Our Go and Java services show no keys in their code either.

**Tomas:** Those SDKs use the default AWS credential provider chain. Go hands `bedrock.WithLoadDefaultConfig(context.Background())` to `anthropic.NewClient`. Java hands `BedrockBackend.fromEnv()` to `AnthropicOkHttpClient.builder().backend(...)`.

**Priya:** Is there anything to watch when we upgrade packages?

**Tomas:** Yes. The latest SDK version sends API version `2026-10-21` by default. Models numbered 4.6 or lower, including this one, don't support it on Bedrock and can answer with a 400 error. We keep the SDK version we run today and pin it.